**Q: Which tools come with the Palo Alto Networks Idira plugin for Claude?**

The marketplace listing for Idira Secure AI Agents, which appears under the title "Secure AI Agents," names two tools:

- `list_database_targets`
- `run_query`

Those two names make up the whole tool list that Palo Alto Networks shows for the plugin, and the listing gives them without parameters or descriptions. For context, the plugin connects Claude to MCP servers and databases through the Idira Identity Broker, its single governed path, once an organization's security team has registered each server or database in Idira.